**Reusing a role, tone, or format across sessions**

Giving Claude the same role, tone, or output format in many sessions and projects does not require retyping the instructions each time. They can be written once in a markdown file: metadata like `name` and `description` goes in frontmatter at the top, and the prompt text goes underneath. Claude Code and the Claude Agent SDK call this kind of saved instruction file an output style.

```markdown
---
name: Code Reviewer
description: Thorough code review assistant
---

For every code submission:
1. Check for bugs and security issues
2. Evaluate performance
```